# Environment variables in Claude Code cloud environments

A cloud environment is the configuration that a Claude Code cloud session runs in, and one of its settings is a list of environment variables. The list follows `.env` format, with one `KEY=value` pair on each line:

```text
NODE_ENV=development
LOG_LEVEL=debug
DATABASE_URL=postgres://localhost:5432/myapp
```

Plain values like these need no quotes. When a value is wrapped in a matching pair of quotes, the quotes are not part of the value. Two kinds of value should be quoted: one that spans multiple lines and one that contains `#`. In an unquoted value, `#` begins a comment and the rest of the line is dropped.

A session reads the list into ordinary environment variables, which the commands that Claude runs can read. There are exceptions. Claude Code keeps `OTEL_*` variables for its own telemetry export, and an Anthropic-hosted environment keeps model provider credentials such as `ANTHROPIC_API_KEY` from commands.

Reading does not happen continuously. In an Anthropic-hosted environment, a session that already exists holds on to the values it last read, even after you edit, add, or remove a variable. It picks up the change when its VM is restored or rebuilt. A restore happens when you send a message after the VM paused while idle, and a rebuild happens when you reopen the session after the paused VM was reclaimed.

The values are not private: anyone who uses the environment can read them. In an Anthropic-hosted environment, a key that the agent proxy can attach to a request belongs in a network secret, which is stored outside the session's VM and added to outgoing requests by that proxy.